# Cleanup checklist for older Claude requests that return JSON

JSON outputs, one of the Claude API's two structured outputs features, make Claude's response follow a schema. Code written during the beta, or before it adopted the feature, often carries leftovers. Search for these four.

**1. The API field `output_format`.** It is deprecated. Put the schema in `output_config.format`, which works without a beta header. A request that keeps the old field must send the `structured-outputs-2025-11-13` beta header, or the API answers with a 400 error. Move the schema before deleting the header.

**2. Schema dictionaries in the Anthropic Python SDK.** From v1.0 onward, `output_format={...}` with a dictionary raises a `TypeError`. Pass the schema through `output_config`.

**3. Pydantic models in the Python SDK.** Leave these alone. A model class given to `parse()` or `stream()` as `output_format=Model` keeps working with no edit and no beta header, because the SDK sends it as `output_config`:

```python
class Invoice(BaseModel):  # Pydantic model
    vendor: str
    total: float

response = client.messages.parse(
    model="claude-opus-5-6",
    max_tokens=1024,
    messages=[{"role": "user", "content": invoice_text}],
    output_format=Invoice,
)
```

**4. Prefilled responses.** Prefilling means writing the start of Claude's reply in the request, such as an opening brace. A request that uses JSON outputs can't prefill the response, so remove the prefilled text and let the schema set the format.

When testing afterward, look closely at requests that include web search. They succeed together with `output_config.format`, so no error draws attention to them, but the JSON they return carries no citations. Downstream code that expects citations needs to be adjusted.